**Confusing day with Claude Platform on AWS. Sign-up said it failed to enable federation, and later the CLI printed an ERROR saying it was already enabled. Did I break the account?**

Neither message means that anything is broken. The banner "Sign-up failed: Failed to enable OutboundWebIdentityFederation" can show up on the first submit of the sign-up page because the IAM enablement can take a moment to take effect. Clicking **Continue** again is the fix.

The second message comes from this command:

```bash
aws iam enable-outbound-web-identity-federation
```

A response of `[ERROR] (FeatureEnabled) ... already enabled` tells you that outbound web identity federation is already on for your AWS account. Despite the ERROR label, you can move on to the next Claude Platform on AWS setup step.